A new marketing coordinator at a furniture maker, Aisha, has her manager's strategy notes and a kickoff meeting on the calendar. She has given Claude access to the campaign folder in the Claude desktop app but isn't sure what to type.

Claude Cowork has a suggested prompt for a campaign brief, and she can copy it as is:

```
Turn the strategy notes into a formatted campaign brief: objective, audience, key message, channel plan, timeline, and success metrics. Then build a short deck from the brief to walk the team through at kickoff. Keep the voice consistent with our brand guidelines.
```

The prompt relies on the folder holding the strategy notes, brief template and brand guidelines. Claude reads them there and writes the brief and deck back. It works with or without the Marketing plugin.